Replaying old conversations sounds risky to the developer of a print-shop assistant, whose tools submit jobs to real printers. She pictures four hundred duplicate posters. The replays belong to `/claude-api preserved-thinking-migration`, the Claude Code subcommand that finds and fixes history edits which invalidate `thinking` blocks. Under preserved thinking, such a block is valid only while the `system` prompt, `tools`, and earlier messages stay unchanged.

The printers stay idle. Each replay sets `tool_choice` to `none`, so no tool runs, and each one requests only a few output tokens. The replays do cost money: they are real Claude Messages API requests, billed at the model's normal rates. The `claude-api` skill states the cost and asks for her approval before it sends them, so she sees the figure first.